Before leaving on Friday, product engineer Selin set Claude working on a task that touched an outside tool. On Monday she finds that it had stopped to ask her permission for a call, sat waiting, and then expired.

In an Anthropic-hosted environment, the VM behind a Claude Code cloud session pauses after a period of inactivity and can later be reclaimed. Waiting on a person counts as inactivity: a session is inactive while it waits for approval of an MCP connector tool call or for a sign-in to an MCP server, and it can expire during that wait. Selin reopens the session from claude.ai/code, which provisions a fresh VM with her conversation history. On later tasks she checks in from her phone to answer pending approvals.